**The access token from in-app Workforce Identity or Entra ID sign-in**

The access token that Claude Code 2.1.345 and later receives from in-app Workforce Identity sign-in or in-app Entra ID sign-in signs model requests. For that reason, Claude Code in the terminal sends it to the organization's cloud provider, or to the provider's base URL if the admin set one. A second recipient depends on an Enterprise Admin Console field. When **Collector authentication** is **Reuse the inference credential**, Claude Code also sends the access token to the organization's OpenTelemetry collector.